Take the tokens each request used, apply the stated per-token rates, and a dollar figure comes out without any bill being consulted. Anthropic built some charts in its cost-and-intelligence guide for Claude Platform that way. To tell a reader that the amounts were priced from token counts and are not invoice totals, those charts carry the label "notional USD."